"docs: update changelog for v{new_version}" is the commit message prescribed for changelog updates that Claude makes for a new release of the Claude Agent SDK for Python, with `{new_version}` standing for the new version. The order is fixed: Claude first updates CHANGELOG.md and then commits the changes. This instruction is the last line of `.claude/commands/generate-changelog.md`, the file that defines the `generate-changelog` command in anthropics/claude-agent-sdk-python.